**Q: Using the MCP Python SDK. Do I need to send the discovery request myself before I can see what the server supports?**

No. In the Model Context Protocol (MCP) Python SDK, discovery happens while the client connects, and the results are then available on the client object. This pseudo-code shows the pattern, with `app` standing in for your own AI application:

```python
# Pseudo Code
async with Client(stdio_client(server_config)) as client:
    if client.server_capabilities.tools:
        app.register_mcp_server(client, supports_tools=True)
    app.set_server_ready(client)
```

Inside the `async with` block, `client.server_capabilities.tools` indicates whether the server supports tools. At the wire level in protocol version `2026-07-28`, the request that returns a server's identity, capabilities and supported versions is `server/discover`.